**What changes when a skill deletion moves to another platform**

Moving a skill-deletion request between platforms means changing the base URL and the credentials, while the `DELETE` method and the `/v1/skills/{skill_id}` ending stay the same. Microsoft Foundry takes an `api-key` header, Google Cloud (Anthropic managed) takes a gcloud access token as a bearer token, Claude Platform on AWS takes a SigV4-signed request, and the Claude API at `api.anthropic.com` takes an API key as a bearer token. In all four cases the operation is the beta Delete Skill endpoint.